A GitHub Actions job that calls the Claude API through Workload Identity Federation (WIF), which trades GitHub's identity token for a short-lived Anthropic access token, sets five environment variables. `ANTHROPIC_FEDERATION_RULE_ID`, `ANTHROPIC_ORGANIZATION_ID`, `ANTHROPIC_SERVICE_ACCOUNT_ID` and `ANTHROPIC_WORKSPACE_ID` hold identifiers, and `ANTHROPIC_IDENTITY_TOKEN_FILE` holds the path of the file containing GitHub's token. The workspace variable is required when the federation rule covers multiple workspaces.

```yaml
env:
  ANTHROPIC_FEDERATION_RULE_ID: fdrl_...
  ANTHROPIC_ORGANIZATION_ID: 00000000-0000-0000-0000-000000000000
  ANTHROPIC_SERVICE_ACCOUNT_ID: svac_...
  ANTHROPIC_WORKSPACE_ID: wrkspc_...
  ANTHROPIC_IDENTITY_TOKEN_FILE: /tmp/gha-jwt
```